**Q: `Ops Alerts <alerts@example.com>` works in every mail client I've used. Why won't my self-hosted Claude Managed Agents server accept it?**

The server's settings take a bare address in the form `local@domain`, with no display name. `Ops Alerts` is a display name, so the server logs a message containing `must be one plain email address`. Write only this:

```
alerts@example.com
```

The same message appears when you run the `check-mail` command, which shows the mail-related settings errors. Once the address is in the plain form, restart the server.